**`$.ui.toast` duration**

`$.ui.toast` is the mods API method with which a Claude Code mod shows a toast. The toast is shown for 4 seconds unless you pass this option:

```js
{ timeoutMs }
```

In the classic renderer, a mod's newer toast can take the place of its older one, whether that older toast is showing or still waiting to show.